While sketching an admin screen for her publishing company's Claude API organization, a front-end developer named Hana reaches an on-or-off value. She has to decide whether to draw it as a switch that an administrator can flip or as a plain label.

The value is Access Transparency, and in the Claude API's beta Compliance Settings it is represented by the `BetaAccessTransparency` object. That object tells whether Access Transparency is on, and it is read-only. It carries a `type` field with two possible values, `"disabled"` and `"enabled"`. When Access Transparency is on, the object looks like this:

```json
{ "type": "enabled" }
```

A label is the right choice for Hana's screen, since a read-only object reports a state and cannot be used to set one. She shows "On" for `"enabled"` and "Off" for `"disabled"`.